**Claude Tag starts blocking API calls that used to work**

Members of an Enterprise plan organization may report that Claude now says a permission check blocked external API calls in Slack channel threads and routine runs, although it made such calls before. Only actions named in an auto mode allow rule are sure to keep going through. Enterprise admins can disable a model across the organization, and Claude Tag's permission checker stops normally permitted actions when its own model is disabled. That model is Claude Sonnet 5.